# Flashcards: per-attempt settings in server-side fallback

All cards concern entries of the `fallbacks` list, part of the server-side fallback beta on the Claude API. "New" means `server-side-fallback-2026-07-01` and "old" means `server-side-fallback-2026-06-01`.

**Which four settings follow the three-step order on the new beta?** `output_config.effort`, `output_config.task_budget`, `thinking`, and `speed`.

**What are the steps?** First the entry's value; next the request's value, provided the fallback model supports it; last the model's default, without an error.

**The request's effort is unsupported by a fallback model, old beta.** A 400 error, as with unsupported `thinking` or task budget. Set the whole field on the entry.

**An entry has `"thinking": null`.** New: the request's value is bypassed and the model's default applies. Old: treated as not set.

**An entry has `"max_tokens": null`, new beta.** Treated as not set.

**Why are some client libraries risky on the new beta?** Serializing unset fields as `null` clears these settings on every entry. The SDK leaves such fields out.

**The request asks for `speed: "fast"`, and the fallback model lacks it.** Standard speed, on either beta.

**The entry asks for it instead.** A 400 error.

**Which resolved setting is reported back?** Only speed, in `usage.speed`.

**Which thinking type is barred from entries?** `between_tools`.

**Claude Sonnet 5.5 with `between_tools` falls back to Claude Sonnet 5.** The attempt uses `thinking: {"type": "disabled"}`, so no thinking text comes back.

**What happens to preserved thinking blocks?** The fallback model answers without the ones that it can't read.